# Review comments on a team's Claude Code cheat sheet

A teammate drafted these tips for interactive Claude Code sessions:

```text
1. Esc stops Claude and clears everything you queued.
2. /model only takes effect on the next turn.
3. /effort changes the running turn immediately.
4. /fast never affects the running turn.
5. Prompt suggestions are free.
```

All five lines need changes.

**Line 1.** `Esc` interrupts the turn and does not submit the draft in the input box, but it keeps the queue, which holds entries submitted while Claude was working. Claude Code sends those right away. To discard queued messages or commands, take them back first with `Up` from the first line of the input box and clear it.

**Line 2.** `/model` changes the model sooner than that. After you confirm the cache warning, when one is shown, Claude Code uses the new model from its next request in the same turn.

**Line 3.** The command runs immediately, but the new effort level begins with the next message you send. To bring it into the current turn, queue a message while Claude is running tool calls.

**Line 4.** With `/fast`, which changes fast mode, the speed changes by your next turn and can change earlier when you switch fast mode off. When switching it on also changes your model, the new model is used from the next request in the running turn.

**Line 5.** A next-prompt suggestion, the prompt Claude Code proposes after a response, is produced by a short background request to the session's model. It counts toward plan usage limits or API costs. The request is mostly cache reads and a few output tokens, since it reuses the conversation's prompt cache.